**We retry 429s and 503s with the same policy. Fine for linked billing?**

*Long-standing rule in our HTTP layer: both are transient, back off and resend. About to start billing customers on the Claude API.*

Split them. In the linked billing beta, a 503 `overloaded_error` is the one to retry. Use backoff, and when the response includes a `retry-after` header, wait at least that long. The Claude API couldn't confirm whether it can bill the customer, so the request was neither served nor billed.

A 429 `enforced_spend_limit_reached` won't respond to retries. Your organization has reached its usage tier's monthly spend cap, and resending doesn't help even if you change the request to one that you pay for. Request a higher monthly spend cap, or hold the traffic until the next month begins (UTC).